Every screenshot or zoomed image sent back to Claude in a tool result is charged as image input. Non-image results add tokens too. Page text, accessibility trees, and console or network entries are examples from the browser use tool, and tool execution results are the counterpart for the computer use tool. These costs come on top of the definition overhead, so an estimate for computer use or browser use needs to include them.